Latency in Claude prompt caching is the same for both cache durations. An entry stored with `"ttl": "1h"` is neither quicker nor slower than an entry stored with the default 5-minute lifetime. What generally improves with caching is time-to-first-token, the delay before a response starts, and the improvement is generally seen for long documents. The 1-hour option changes how long the entry lasts and comes at additional cost.